**I manage a team of developers who use Claude Code. Asking each of them to run a command and send me their cache numbers doesn't scale. What gives me an organization-wide view?**

Use Claude Code's OpenTelemetry exporter. It reports cache read tokens and cache creation tokens per user and per session, which gives you prompt cache visibility across the organization.

Read the two figures the same way you would for one session. Read tokens were served from the cache and billed at the model's cached token rate, while creation tokens were written to the cache at the cache write rate. A high read-to-creation ratio indicates healthy caching. The `/usage` command and status line scripts are the tools for an individual developer's session.